**One line to stop reprocessing a conversation**

Mei is a solo developer building a language tutor. Lessons run for dozens of turns, and each request makes the model work through the same lesson plan and history again. She wants the smallest possible code change, and proof that it worked.

Automatic prompt caching on the Claude API is that change. A single top-level `cache_control` field turns it on, and the API places the cache breakpoint (the marker for how much of the prompt to cache) for her. With the Python SDK:

```python
request["cache_control"] = {"type": "ephemeral"}
m = client.messages.create(**request)
print(m.usage.cache_read_input_tokens)
```

On a later call in the conversation, `usage.cache_read_input_tokens` shows whether the cache was read. Zero means nothing came from the cache. The saving holds only while the start of the prompt stays identical from call to call.